**Decision guide: Claude for Foundation Models or a Client SDK?**

Two different tools can connect code to Claude, and the choice depends on which interface you want to program against.

*Choose Claude for Foundation Models when* you are writing a Swift app for Apple platforms and want to work through Apple's Foundation Models framework. The package adopts the framework's `LanguageModel` protocol on Claude's behalf, so what you know about `LanguageModelSession` carries over: `respond(to:)`, streaming, guided generation, and tool calling work as they do for Apple's on-device model.

*It also fits when* one app should use both models. Your app, not the framework, determines where work goes. Each `LanguageModelSession` receives the model you pass to it, so one session can run on Claude while another runs on the device.

*Choose a Client SDK when* you want direct access to the Messages API in another language. Claude for Foundation Models is not a general-purpose Messages API client. What it exposes publicly is the provider conformance together with types that configure it or report on it, for example `ClaudeLanguageModel`, `ClaudeModel`, `AuthMode`, `ClaudeServerTool`, and `ClaudeServerToolActivity`.

*Check the platform floor before committing.* The package needs Xcode 27 (beta) and one of iOS 27, macOS 27, visionOS 27, or watchOS 27, because those OS releases are the ones whose framework supports server-side language models. They are all in beta, and so is the package on the Claude API. Its target is an API introduced in the OS 27 betas, so allow for interface changes during the beta period.